**Q: When did MCP tunnels for Claude come out, and can anyone use them?**

Anthropic announced MCP tunnels in the Claude changelog on May 19, 2026, as a research preview. The changelog entry carried the Beta label and listed the account type as API. The feature connects Claude to MCP servers that live inside an organization's private network.

Access was not open by default at the time of that announcement. An organization with an API account had to request access to the research preview before using MCP tunnels, and organization admins manage the tunnels in the Claude Console.